# Design Note: Keeping `block_binding` in Place When a Conversation Changes Claude Models

**Context.** A service on the Claude Messages API routes one conversation among several models and replays `thinking` blocks each turn. It sends `thinking.block_binding`, the beta object that selects how the API treats blocks failing the preserved-thinking check (the comparison between a block's signature and the history before it). The question is whether the object must be added and removed per model.

**Rule.** With the header `anthropic-beta: thinking-binding-controls-2026-08-01`, acceptance depends on the request's `thinking` type. The object can therefore remain through a switch, provided that each model on the route accepts it with the type being sent.

**Constraints by destination.**

- Claude Fable 5.2 answers type `enabled` with a 400.
- Claude Sonnet 5.5 refuses `block_binding` under its `"between_tools"` type.
- All models return a 400 for `block_binding` combined with `"disabled"`.
- A model without preserved thinking treats the object as a no-op, yet still reports model-check drops, meaning blocks removed because that model cannot read them.

**Decision.** Requests to models that run the check use this configuration:

```json
{"thinking": {"type": "adaptive", "block_binding": {"prefix_mismatch_behavior": "drop_block"}}}
```

For the Claude Fable 5.2 leg, which previously omitted `thinking`, the explicit type is no change of mode: that model defaults to `{"type": "adaptive"}` when the key is missing.

**Consequences.** A leg that runs with thinking `"disabled"` must leave the object out, and so must a Claude Sonnet 5.5 leg that keeps `"between_tools"`. Before a model joins the route, the team confirms that it accepts `block_binding` with the thinking type it will be sent.